`max_content_bytes`, nested under `traces`, is a size setting in the Admin API request that adds a Claude telemetry destination, the OTLP endpoint that receives the Claude API's OpenTelemetry spans. Its unit is bytes. Pick a value that your observability platform accepts. The spelling changes with the SDK language: C# and Go write `Traces.MaxContentBytes`, Java and PHP write `traces.maxContentBytes`, and the base form of the name is `traces.max_content_bytes`.